Speed and coverage in a dynamic workflow run come from fanning out: agents read the items in parallel and their results are combined. Higher quality has a different source, and getting it adds roughly one extra agent for each item. That source, in Claude Managed Agents (beta), is a second agent's review of every item. A job that must be cheap or fast is better off without the review step.